**Q: Bash one-liner to grab just the YAML frontmatter from a plugin's `.local.md` file?**

The hook scripts of two Claude Code plugins, multi-agent-swarm and ralph-loop, both do it with the same `sed` expression. Frontmatter here means the YAML block between the `---` marker lines at the top of the settings file. In ralph-loop's `hooks/stop-hook.sh` it reads:

```bash
RALPH_STATE_FILE=".claude/ralph-loop.local.md"

FRONTMATTER=$(sed -n '/^---$/,/^---$/{ /^---$/d; p; }' "$RALPH_STATE_FILE")
```

The command prints the lines that lie between the `---` markers and drops the markers themselves. The multi-agent-swarm hook `hooks/agent-stop-notification.sh` runs the identical expression against `"$SWARM_STATE_FILE"`, which points to `.claude/multi-agent-swarm.local.md`. Each script then pulls individual fields out of the `FRONTMATTER` variable.